Whether the organization has access to a model is one of four points to verify for a particular connection error in Claude Desktop on 3P. The other three are the project ID, the workspace ID, and the model ID, for example `claude-sonnet-5-5`. This list applies when the provider is Claude Models on Google Cloud (Anthropic managed), Anthropic's Claude API billed through Google Cloud, and Google's response to the request is HTTP 404.